**Q: I've used Pydantic for years, so I'd write a nested `Config` class, `validator` and `.dict()` in my MCP input models. Those are still the way to go?**

No. For Pydantic v2, the Python MCP server guide in Anthropic's mcp-builder skill names a replacement for each of the three. Use `model_config` instead of a nested `Config` class, `field_validator` instead of `validator`, and `model_dump()` instead of `dict()`. The guide describes both `validator` and `dict()` as deprecated.

Its `CreateUserInput` example shows the configuration style it recommends:

```python
from pydantic import BaseModel, Field, field_validator, ConfigDict

class CreateUserInput(BaseModel):
    model_config = ConfigDict(
        str_strip_whitespace=True,
        validate_assignment=True
    )
```